An organization on Claude Models on Google Cloud (Anthropic managed) can accept the terms and still lack access, because Anthropic also needs a record that the organization processes no protected health information (PHI). There are two routes to that record: answering the Verification Portal's PHI prompts if they appear, or otherwise asking the Anthropic account team to add it. HIPAA readiness is no longer an option for the organization once the record exists. Accepted terms and this record are both required to get the beta Enterprise Frontier Safeguards (EFS).